**Worked Example: From a Request to a Booking Link with the Taskrabbit Connector**

Suppose a user wants help at home and has added Taskrabbit Booking Assistance to Claude. This is the Taskrabbit MCP connector offered on the Claude marketplace at claude.com/marketplace/plugins/taskrabbit, where an "Add to Claude" link appears. Its purpose is finding and booking local Taskrabbit services nearby. The steps below follow the order that the marketplace listing describes.

1. **Availability.** The connector lets Claude check service availability in the user's location. The remaining steps apply when the service turns out to be available.
2. **Scoping.** Claude asks scoping questions, meaning questions that help it understand the user's needs. The user might be asked how many rooms are involved and what type of space it is. Room count and space type are the listing's own examples, and other relevant details can come up as well.
3. **Pricing.** Once the needs are understood, Claude surfaces local pricing. The listing calls this pricing accurate.
4. **Booking link.** Claude finishes by connecting the user with a link for booking.

The connector supplies three tools to Claude, under these exact names:

```
check_service_availability
generate_deep_link
list_supported_services
```

In this example the user ends the conversation with three things: confirmation that the service is offered in their location, a local price that follows from the scoping conversation, and a booking link.